A company expanding its help desk to French, Arabic and Swahili speakers can keep one bot rather than building a new one per market. Claude's multilingual support lets the same deployment converse with all of these customers, though performance varies by language and each one should be tested. The pattern is a customer support chatbot built on Claude, described in Claude Platform's Customer support agent guide.